A graduate program director is considering an AI-guided brainstorming exercise for incoming students, and she wants to know whose thinking lies behind it so she can assign the original reading. The Intuition Pumps skill in Anthropic's bio-research plugin states its origin. It is based on the problem choice framework developed by Michael A. Fischbach and Christopher T. Walsh, as described in "Problem choice and decision trees in science and engineering," published in Cell in 2024. The skill gives scientists systematic prompts, called intuition pumps, for generating research ideas and flags common ideation traps. She can list the Fischbach and Walsh paper in Cell as the background reading for students who work through the skill with Claude.